Code w/ Claude was set to go to Tokyo after London, on June 5–6, according to Anthropic's May 26, 2026 recap of Code w/ Claude London 2026. The recap said that all Day 1 keynotes and breakout sessions in Tokyo would be streamed live. It also said that recordings of the London keynote and breakout sessions were available for anyone who had missed the livestream.